**Three checks for a blocked lookup on Pro, Max, or Ultra**

When Claude can't get to a database or website while using the Claude Science beta on a Pro, Max, or Ultra plan, open **Settings > Capabilities** and check three things:

- A notice about new resources means that plugin sites await your approval, so allow them.
- **Allow plugin-listed web requests** has to be turned on.
- The network setting has to be turned on as well. Depending on the account, its label is **Allow network egress** or **Use the internet while making files**.